While porting a config-file writer, a contractor notices that the old Python code mangles strings containing control characters. Fixing it during the port seems obviously kind. Should she?

The run1-toml difference report in Anthropic's code-migration-kit-with-claude-code repository faced this in toml 0.10.2. Python's `_dump_str('a\x01b')` drops the escape backslash and returns `"ax01b"`. Translation A (rulebook-driven) reproduced the corruption through an invented `_repr`, since the rulebook had no mapping for `%r`. Translation B (scratch) used `escapeString` and emitted valid TOML.

The verdict was "rulebook right" on posture. The migration's acceptance gate is behavioral comparison against the original, so B's fix would make every control-character scenario differ, indistinguishably from translation errors. The report still called the fix real and said it should ship as a flagged post-parity patch, recorded as Amendment 1.